A quality assurance lead is puzzled by a pattern she has read about: a model handles realistic document searches well, yet stumbles when a tester plants an unrelated sentence. She wants to know how realistic tests could miss that.

Anthropic faced this with Claude 2.1. In its December 6, 2023 article "Long context prompting for Claude 2.1," it described asking about a line that already belonged in Paul Graham's Viaweb essay, which Claude 2.1 answered correctly at any position. From that result Anthropic concluded that Claude 2.1 was much more reluctant to answer when a sentence seemed out of place in a longer context, and was then more likely to claim it could not answer based on the context given. Anthropic noted that evaluations targeted at real-world long context retrieval tasks had not captured this particular cause of reluctance.